**Question from a developer: explicit federation credentials while an API key is still set**

*"I am moving a Python service from a static Claude API key to Workload Identity Federation. `ANTHROPIC_API_KEY` is still in the container. Which credential does this client use?"*

```python
from anthropic import Anthropic, WorkloadIdentityCredentials, IdentityTokenFile

client = Anthropic(
    credentials=WorkloadIdentityCredentials(
        identity_token_provider=IdentityTokenFile(
            "/var/run/secrets/anthropic.com/token"
        ),
        federation_rule_id="fdrl_...",
        organization_id="00000000-0000-0000-0000-000000000000",
        service_account_id="svac_...",
        workspace_id="wrkspc_...",
    ),
)
```

It uses the federated credentials, exchanging the JWT in that file for a short-lived Anthropic token. Constructor arguments are the top tier of five in the Anthropic SDK, and the first source to yield a credential is used. `ANTHROPIC_API_KEY` and `ANTHROPIC_AUTH_TOKEN` come second, ahead of an explicit `ANTHROPIC_PROFILE`, the federation environment variables and the implicit active profile.

The recommended production pattern is a zero-argument `Anthropic()` with federation variables injected per environment. There the key outranks federation, which allows a migration without downtime:

1. Set up federation alongside the key, verify that the federation rule matches the workload's token, and keep `ANTHROPIC_API_KEY` set.
2. Run the CLI's `ant auth status` in the workload. It should still name the API key.
3. Remove the variable from the container environment, CI secrets and shell profiles. Rerun the command and look for the federation source.
4. With the service running on its federated token, delete the key in the Claude Console at `platform.claude.com/keys/api-keys`.